**`user.define_outcome` descriptions that contain end-user text**

The description of a `user.define_outcome` event, like the text of a `user.message` event, is read as the developer's intent when Claude Managed Agents evaluates tool calls under the `auto` permission policy. Untrusted end-user text copied into either place receives that same weight, so it can get a call allowed. To guard against this, give `always_ask` to each tool that the end user should not run unreviewed. That policy pauses the call until the client answers with a `user.tool_confirmation` event.

```json
{ "name": "bash", "permission_policy": { "type": "always_ask" } }
```